`web-analytics-analyst` is included in the Windsor.ai for Web Analytics plugin for Claude, whose listing describes it as a "Web analytics and SEO analyst for Windsor.ai." It is meant for multi-step work across Google Analytics 4 (GA4), Search Console, Google Business Profile, Bing Webmaster Tools, PageSpeed Insights and the SEO and product analytics tools.